If large directories get duplicated in every git worktree that Claude Code creates, symlinking them avoids the copies, and `worktree.symlinkDirectories` is the key for that. If each worktree needs just a few directories, `worktree.sparsePaths` limits the checkout to those. The choice of starting point for a new worktree, either your local HEAD or the remote default branch, belongs to `worktree.baseRef`. All three sit under the `worktree` setting, and user, project, local and managed settings files each accept them.